`blockReadsOutsideWorkingDirectories`, the Claude Desktop key that limits reads outside a Code session's working directories, has two version requirements. The app must be Claude Desktop 1.46388.1 or later, and the block applies only in sessions running Claude Code v2.1.257 or later. When the app can't install its current Claude Code engine and a session falls back to an engine older than v2.1.257 still present on the device, that session has no block, and the app logs a warning.